A freelance copywriter has scattered notes about when she uses AI in her work: a line in her phone, a half-finished list in a notebook, a few habits she has never written down. She wants one guided session that helps her turn them into something coherent.

"Putting It All Together," a lesson in Claude Academy's AI Fluency for Creative Work course, fits that need. It has two main parts. The first is a 12-minute video that follows one illustrator's work and workflows from describing a practice to reaching decisions about AI. The second is an exercise called "Your Personal AI Use Policy," in which she assembles everything she has built in the course into one living policy. She watches the video to see the reasoning demonstrated, then completes the exercise for her own writing practice.